**My understanding is that MCP conformance testing works with golden traces, so any language can reuse the same fixtures. Did I get that right?**

That was the approach in SEP-1627, and it was dropped. SEP-2484, the Model Context Protocol process proposal created on 2026-03-27, superseded SEP-1627 and did not carry golden traces forward. It adopted a scenario-and-checks model, in which scenarios are authored in TypeScript in the conformance repository and individual checks exercise the normative requirements of a SEP.

SEP-2484 described this as a trade: the model gives up language-neutral fixtures and gains runtime expressiveness. One part of SEP-1627 was set aside without being rejected, namely its protocol-debugger ideas, which SEP-2484 called valuable future work.